Jessica Tan sells phone cases through short videos, Bing search and Amazon. When a product sells out, she needs to stop the matching ads fast and move money elsewhere, and she wants to know how much control a chat tool gives her on these three platforms.

The listed changes in Windsor.ai for Paid Media, a Claude marketplace plugin, are narrower here than for Google Ads or Meta Ads. On TikTok Ads and Microsoft Ads it can pause or enable campaigns and ad groups and set budgets; on TikTok Ads it can pause or enable individual ads as well. On Amazon Ads it can pause or enable Sponsored Products campaigns and set daily budgets. That covers pausing the sold-out case and shifting budget, with Claude asking Jessica to confirm each change.